Ingrid handles accounts payable at a manufacturer whose books are not kept in US dollars. She usually settles vendor bills with the company card and wants to know whether that will work for Claude.

Payment options on the Claude Enterprise plan depend on how it is bought. A self-serve plan, purchased online, takes a credit card or an ACH bank transfer, and only in USD. A sales-assisted plan, arranged through Anthropic's Sales team, takes a credit card, ACH, or invoicing, and it supports multiple currencies. Because Ingrid needs a currency other than USD, sales-assisted is the route that fits. Her card habit has one limit there: when a sales-assisted invoice is $50,000 or more, bank transfer (ACH or wire) is the only method available.